**Q: Persona template in Anthropic's synthesize-research skill: what does it contain?**

A: The template in this skill, which belongs to Anthropic's product-management plugin, opens with the line `[Persona Name] — [One-line description]` and then has six sections:

- **Who they are**: role, company type and size, experience level, and how they found or started using the product.
- **What they are trying to accomplish**: primary goals, jobs to be done, and how they measure success.
- **How they use the product**: frequency and depth of usage, key workflows and features, and tools used alongside it.
- **Key pain points**: the top 3 frustrations or unmet needs, plus workarounds.
- **What they value**: what matters most in a solution and what would make them switch or churn.
- **Representative quotes**: 2-3 verbatim quotes capturing the persona's perspective.